The test request in zero data retention (ZDR) setup on Amazon Bedrock covers the models that the `bedrock-mantle` check for `allowed_modes` (the retention modes a model permits) couldn't find. Send one to each of those models after the account's retention mode is `none`. There are two outcomes:

- **Amazon Bedrock answers:** your account can use the model with ZDR.
- **Amazon Bedrock returns a `ValidationException` about the retention mode:** set the mode back to its earlier value and contact your Anthropic account team.